`ZOOM_ACCOUNT_ID` is a `.env` key for Zoom WebSockets integrations that is required in Server-to-Server (S2S) OAuth mode. The websockets skill of the partner-built Zoom plugin for Claude, in the anthropics/knowledge-work-plugins repository, describes its use as the account-level token grant for service apps. Its value is found in Zoom Marketplace, under the Server-to-Server OAuth app credentials.

```
ZOOM_ACCOUNT_ID
```